**Code review: the `key` method of a TypeScript desktop driver**

The submitted code belongs to a driver that extends `BetaAbstractComputerToolset20260801`, the beta computer toolset class in the Claude TypeScript SDK. `this.display` is the team's own desktop wrapper.

```typescript
protected override async key(
  ctx: BetaToolsetCallContext,
  input: BetaComputerKeyInput
): Promise<void> {
  await this.display.press(input.text, Math.min(input.repeat ?? 1, 50));
}
```

**Keep: the driver looks at `repeat`.** The SDK places no bound on `repeat`, `duration`, or `scroll_amount`, and it shouldn't be counted on to check input, so each method must verify the fields it uses.

**Change: don't clamp.** `Math.min` quietly turns an oversized request into a different one. Throw `ToolError` so that Claude reads the reason and can send a corrected call. The limit of 50 is this team's choice, not an SDK value.

```typescript
import { ToolError } from "@anthropic-ai/sdk/helpers/beta/toolsets";

// inside key()
const repeat = input.repeat ?? 1;
if (repeat > 50) {
  throw new ToolError(`repeat ${repeat} is above the limit of 50`);
}
await this.display.press(input.text, repeat);
```

Apply the same treatment to off-screenshot points, multi-minute `wait` calls, and very large scroll amounts.

**Keep: the `void` return.** Action tools such as `key` return nothing or a single line of text. Claude gets a short confirmation (for a click, `Clicked.`), and any returned line comes after it in its own text block. Only three tools differ: `screenshot` and `zoom` return `BetaScreenshotResult`, delivered as one image block, and `cursor_position` returns `BetaComputerCursorPositionResult`, delivered as `X={x},Y={y}`.